**One KMS key per EFS region, or can they share?**

*We have `us` and `eu` buckets for our Claude platform on Google Cloud. Do I need two keys, and which flags should I use?*

A single Cloud KMS key can cover several regions for Enterprise Frontier Safeguards (EFS, in beta), where a region means a group of endpoints such as `us`, `eu`, or `global`. Pick a `LOCATION` consistent with your data residency rules, then create the key ring and the key:

```bash
gcloud kms keyrings create KEY_RING \
  --project=KEY_PROJECT_ID --location=LOCATION

gcloud kms keys create KEY \
  --project=KEY_PROJECT_ID --keyring=KEY_RING --location=LOCATION \
  --purpose=encryption --protection-level=hsm
```

The key itself is optional for EFS. When one key is shared, the EFS key service still needs access granted separately for every region it serves.